Facilities staff at a university want to ask Claude about room bookings, which sit behind a Model Context Protocol (MCP) server on the campus network. The developer has confirmed that the university is on the Claude Enterprise plan and is ready to schedule the deployment work. She hasn't yet looked at how the claude.ai organization itself is configured.

An MCP tunnel in Claude Enterprise is the feature for adding a private MCP server as a custom connector, but the plan isn't the only condition. MCP tunnels in claude.ai aren't available under some compliance configurations. The HIPAA configuration is one example, and it is not given as the complete list. Before booking infrastructure time, she should find out whether the organization uses a compliance configuration that rules tunnels out. Access itself comes only by asking the Anthropic account team.